**Q: Which field gives the web search count in beta Analytics?**

That is `web_search_requests`, a field of the `BetaAnalyticsServerToolUse` object in the Claude API's beta organization Analytics reference. Its type is `number`, and its description reads "The number of web search requests made." The shape looks like this:

```
BetaAnalyticsServerToolUse object
  web_search_requests: number
```

It is the only field listed for that object. Keep it distinct from the string `"web_search"`, which is a value of the cost type `BetaAnalyticsCostType`; `web_search_requests` is a count of requests.